A React Native mobile app built on the Zoom Video SDK should never contain the Video SDK secret. It should instead rely on short-lived JSON Web Tokens (JWTs), used per session or user context, while the server validates incoming session inputs. These three practices appear under the heading "Security baseline" in the setup guide of the partner-built Zoom plugin, which Anthropic's knowledge-work-plugins repository hosts on GitHub.